**When a Claude Code MessageDisplay hook script fails**

A MessageDisplay hook in Claude Code replaces the on-screen text of assistant messages as they stream. If its script fails, Claude Code falls back to displaying the original text. A missing `jq` binary is one cause for a script that depends on it. The failure is noted only in debug output, and nothing about it appears in the session.